The local filename of a Claude Files API download is up to the calling code. In TypeScript on Node.js, the SDK's download call takes the file ID and returns a response, and the path appears only later, in the write to disk. Between the two, the body becomes a `Buffer` through `Buffer.from`, and `fs.promises.writeFile` stores it:

```typescript
import Anthropic from "@anthropic-ai/sdk"; // 0.119.0 or later
import fs from "fs";

const client = new Anthropic();
const response = await client.files.download("file_011CNha8iCJcU1wXNR6q4V8w");
const content = Buffer.from(await response.arrayBuffer());
await fs.promises.writeFile("output.txt", content);
```

Changing `"output.txt"` changes where the copy lands.